# Code review: spiffe-helper service for a VM calling the Claude API

The change under review sets up a virtual machine with an Idira Secure Workload Access (SWA) identity to reach the Claude API through Workload Identity Federation. spiffe-helper writes the JWT-SVID, the short-lived token holding the workload's SPIFFE ID, to a file. The submitted `helper.conf`:

```text
agent_address = "/tmp/swa-agent/public/api.sock"
cert_dir      = "/run/swa-agent/anthropic"
daemon_mode   = true

jwt_svids = [{
    jwt_audience       = "https://api.anthropic.com"
    jwt_svid_file_name = "token"
}]
```

**Socket path.** This address is the Kubernetes one. VMs and bare-metal hosts use `agent_address = "/run/swa-agent/api.sock"`. The other lines are right, and the `token` file will be written under `cert_dir`.

**Directory creation.** The pull request notes that the author made `cert_dir` by hand. Choosing a tmpfs directory is correct, because it keeps the token off disk, but a reboot empties tmpfs. The system service has to create the directory on start. With systemd, add:

```text
RuntimeDirectory=swa-agent/anthropic
RuntimeDirectoryMode=0700
```

**User.** The service should run `spiffe-helper -config helper.conf` as the same user as the workload. Please also restrict the token file to that workload, since any process able to read it can call the Claude API under the workload's identity.

**SPIFFE ID.** The description fills in the Kubernetes template, `spiffe://<trust-domain>/<node-group>/ns/<namespace>/sa/<service-account>`. For a Unix host the default node group template is `spiffe://<trust-domain>/<node-group>/workload/<identifier>`. Complete that one for the federation rule, unless the node group has a custom template.